To match a Managed Agents deployment run with the cron slot that fired it, look for an object like `{"scheduled_at": "2019-12-27T18:11:19.117Z", "type": "schedule"}` in the run's record. The type `"schedule"` marks a run started by the deployment's schedule, and `scheduled_at` is a date-time in UTC. At most one run is recorded per `deployment_id` and `scheduled_at` pair. This object is the `trigger_context` of each scheduled run in the response of the Claude API's beta List Deployment Runs endpoint.